**I'm about to call `events.send` to talk to my Claude Managed Agents session from Ruby. Is that the right method name?**

Almost: it's `send_`, with a trailing underscore. The Ruby SDK names it that way to avoid shadowing `Kernel#send`. Give `client.beta.sessions.events.send_` the session ID as the first argument and an `events:` array holding a `user.message` event:

```ruby
client.beta.sessions.events.send_(
  session.id,
  events: [{
    type: "user.message",
    content: [{type: "text", text: "Review the auth module"}]
  }]
)
```

The message's `content` is an array of blocks, here a single text block. `session` is the object returned by `client.beta.sessions.create`. If you plan to read the agent's reply from the event stream, open that stream before making this call, since it delivers only events that happen after it opens.